**Q: Our team already has an HTML email with wording that everyone signed off on. Am I right that Email Design & Copy - Automations.app can rework the HTML and leave that wording alone?**

Correct. The `edit-email-html` skill in the Email Design & Copy - Automations.app plugin, from the Claude marketplace, revises an existing HTML email while preserving approved copy, brand elements and campaign requirements. The skill has a second use as well: it converts a design, copy or mockup into inbox-safe HTML, with the same three things preserved. For that conversion, the listing specifies that the material is user-owned, so it refers to a design, text or mockup that belongs to you.